# What CLAUDE.md is and why Claude Code needs it

Claude Code works on a codebase in sessions, and knowledge about the project has to reach each new session from somewhere. When a project has no CLAUDE.md file, every session starts fresh. Claude Code has to explore the codebase again, work out which dependencies are needed and discover which features have already been implemented. Along the way it sometimes makes assumptions, and those assumptions make it harder for the developer to steer it in the right direction.

CLAUDE.md is the file that solves this problem. It is a Markdown file added to the root of a project, and it gives Claude Code persistent memory about that project. Claude Code reads it automatically every time a session starts, so the developer does not have to point to it. A useful comparison is an onboarding script for the codebase: the information a newcomer needs before starting work, delivered at the beginning of each session.

The mechanism is simple. Claude Code appends the contents of the CLAUDE.md file to the user's prompt. A request typed by the developer therefore arrives together with whatever the file says about the project.

Context is often what separates a frustrating Claude Code session from a productive one, and CLAUDE.md is how a developer supplies that context. Three subjects make up the starting content:

- the stack, meaning the frameworks and libraries the project is built with
- the developer's preferences
- the commands used on the project

The file does not have to be complete on the first day. It begins with those three subjects and is built up over time as work on the project continues.